**Kicking off Claude Managed Agents jobs that have no single artifact**

Picture an agent that updates tickets in an outside system, another that chats with a person, and a third that handles requests as they arrive. None of them produces one deliverable, which is the case that `user.define_outcome` and its graded rubric serve by default. In Claude Managed Agents, a session for this kind of record-changing, conversational or request-stream work begins with `user.message`.